Raising effort comes before changing models. A team whose long-running agent underperforms in its evals on Claude Opus 5.6, the recommended first pick for most workloads, should retest with a higher effort setting. If a gap remains after that, the task is a candidate for the model aimed at demanding reasoning and long-horizon agentic work. That model is Claude Fable 5.2, ID `claude-fable-5-2`, the most capable one Anthropic offers to every customer.